The close-month skill, part of Anthropic's Small Business plugin, has the owner either triage or explicitly skip every item flagged during reconciliation, such as uncategorized transactions, suspicious duplicates and missing receipts. When Claude writes the closing recap, the skill tells it to list anything that was skipped rather than resolved. The stated reason is so that the owner can come back to it.